**What if Claude is mid-task when I delete its session?**

*We run Claude Tag sessions on self-hosted runners. One is still working, and I'm wondering whether it finishes first and cleans up after itself.*

It does neither. Deleting the session through the Compliance API (Enterprise plan with the API enabled, endpoint in beta) halts whatever Claude is doing in that session, and any output not yet saved is lost. On self-hosted runners, work the session hasn't pushed can be lost as well. Files that the session left on your runners aren't removed by the call, so your organization has to delete those itself. If you want to keep the in-progress results, get them saved or pushed before you send the request.